**The session already tells me who's logged in. Why would the form for adding Sign in with Claude also need the account ID, and what do I keep afterward?**

You need both so that you can compare them. Put the account's ID in the form. When the form arrives, continue only if that ID equals the account logged in to this browser's session.

Once they match, store the session's account ID on your server next to the three values that you create to start the sign-in: `state`, `nonce` and the code verifier. Keep none of them past the end of the attempt. After you link the account or show an error, delete all four values so that nobody can reuse them. Sign in with Claude is a beta service, so its behavior can change.